For one diagnostic screen in a beekeeping log app, a developer abandoned the Anthropic Python SDK and hand-wrote an HTTP request to the Claude API. He needed the response headers, and he now maintains his own parsing code for the reply.

The SDK covers this case. When raw headers or other response metadata are needed, the call goes through `client.messages.with_raw_response.create(...)`, with arguments such as `model`, `max_tokens` and `messages`:

```python
import anthropic

client = anthropic.Anthropic()
raw = client.messages.with_raw_response.create(
    model="claude-opus-5-6",
    max_tokens=1024,
    messages=[{"role": "user", "content": "Summarize: hive 3 calm, queen seen."}],
)
print(raw.headers.get("request-id"))
message = raw.parse()
```

The result exposes `raw.headers` for the diagnostic screen. Calling `raw.parse()` then gives the `Message` object that `messages.create()` would have returned, so the hand-written request and its parser can both be deleted.